While building an internal form for registering encryption keys with Anthropic, a tools developer copies the region dropdown from another of her company's forms, with a dozen choices in it. She wants to know which of those choices the Claude API will take.

The relevant setting is `geo`, an optional body parameter of the beta Create External Key endpoint (`POST /v1/organizations/external_keys`). It sets the data residency geo, which selects the region the key is used in. Only `us` is supported, so the dropdown has nothing to offer beyond one value. She can remove it and either omit the parameter or send the supported value in the request body:

```json
"geo": "us"
```

The external key config returned by the endpoint also has a `geo` string, which her form can display to show where the registered key is used.